"If I run this check, do I just get a pass or fail?" A junior developer on a ticketing website asks this after a colleague suggests she assess her changes before committing. She wants something she can act on, and something she can discuss with a reviewer.

The check is the `/risk-score` command of PagerDuty Pre-Commit Risk Score, a plugin from PagerDuty that compares uncommitted code changes with PagerDuty incident history. Its output is a structured risk assessment with four parts:

- a score on a 0-5 scale
- incident context
- structural risk signals
- actionable recommendations

The number is only one part of the result. Alongside the 0-5 score she receives context about incidents, the structural risk signals and recommendations to act on. She needs a PagerDuty API key for the plugin to work.